**`liquid-lsp`**

`liquid-lsp` is the Claude Code code intelligence plugin for Liquid. Its language server binary is `shopify`, which comes from the Shopify CLI. Shopify maintains this plugin, and Anthropic's official plugin marketplace lists it. Anthropic itself maintains the code intelligence plugins for C/C++, C#, Go, Java, Kotlin, Lua, PHP, Python, Ruby, Rust, Swift, and TypeScript and JavaScript.